**Q: Once our main agent calls the specialists as tools, the multi-agent problems are basically solved, aren't they?**

Not entirely. Anthropic, writing in October 2026 about agents built on Claude Platform, describes calling subagents as tools as a good first step but names three failure modes that remain. First, each specialist still has its own prompt, context, owner team, and evals. Second, each call still hands back a lossy summary, so detail drops out between the specialist and the main agent. Third, every call is a nested model loop, which adds latency. The further step Anthropic describes is folding subagents into the main agent by turning them into skills and tools.